Every Monday a batch of new hires joins a support center, and Devon's onboarding script needs to place each one on the right access team. It should first check who already belongs.

The Anthropic Python SDK handles membership of RBAC (role-based access control) groups under `client.organization.rbac_groups.members`, which offers both the read and the write Devon needs.

```python
# client: an Anthropic Python SDK client
current = client.organization.rbac_groups.members.list(rbac_group_id)
member = client.organization.rbac_groups.members.add(rbac_group_id, **params)
```

Both calls use /v1/organizations/rbac_groups/{rbac_group_id}/members. `list(rbac_group_id, **params)` sends a GET and returns `SyncPageCursor[RBACGroupMember]`, a cursor-based page of members. `add(rbac_group_id, **params)` sends a POST and returns one `RBACGroupMember`. In these two methods the group ID is the first argument and can be passed positionally, with anything else supplied as keyword parameters.